**Q: The login server for our MCP tools is only reachable on the corporate network. Does it have to go through the Claude Enterprise MCP tunnel too, or just the MCP servers?**

It needs a route of its own. A route is a named entry that points the tunnel's proxy at one server. For OAuth sign-in through a tunnel, the authorization server requires a route in either of two cases: it is inside your network, which is your situation, or its source-IP allowlist blocks Anthropic.

Beyond that, keep the route list strict. In a Docker Compose deployment of the tunnel stack, route only to MCP servers that require OAuth and, when sign-in needs it, to their authorization server. An MCP server that doesn't require OAuth should not get a route.